**`anthropic_telemetry_destination`**

`anthropic_telemetry_destination` is a resource type that Anthropic Terraform provider 0.3.0 added, with its data sources, on 2026-12-16. A destination managed as `anthropic_beta_telemetry_destination` can switch to it and be kept: change the type in the block and its references, remove `betas`, and add a `moved` block from the old address to the new one, which needs Terraform 1.8 or later. Without that block, Terraform plans to destroy the destination and create another. The beta type stays available.